Claude Tag sessions place extra requirements on a Claude Code self-hosted runner, the process that executes sessions on an organization's own host. A runner that serves them needs Claude Code v2.1.229 or later, which is higher than the general runner minimum of v2.1.224. It also needs `python3` on its `PATH`, because the hooks that the control plane supplies for Claude Tag sessions run `python3`. Self-hosted environments are in public beta on Team and Enterprise plans.